**What `mcp-client-2026-11-21` shows about beta headers**

`mcp-client-2026-11-21` is a beta header, and like other beta headers on the Claude API it opens access to something not yet in the standard API, whether an experimental feature or a new model capability. Here the feature is MCP tunnels on Claude Platform, a research preview that lets the Messages API call private Model Context Protocol servers. In the Python SDK, the header value is an argument to `client.beta.messages.create`:

```python
betas=["mcp-client-2026-11-21"]
```